A Safety Notice is a message from Anthropic in Enterprise Frontier Safeguards (beta). Its subject is one or more of your Safety Cases (requests that your team investigate a set of messages) or your organization as a whole. In an Amazon S3 Case bucket, a notice written as a file is at `review-notices/<id>.json`, and Anthropic never changes that file. Not every Safety Notice is written as a file, but the Safety Cases API lists all of them.